The Sendcloud plugin for Claude, which lets a merchant manage Sendcloud shipping by asking Claude, has one tool for duties and taxes and two for dynamic checkout. The first name below creates a duties and taxes calculation. The other two deal with delivery options, one in a `get` form and one in a `post` form.

```
duties-and-taxes_Create_a_duties_and_taxes_calculation
dynamic-checkout_checkout_api_get_delivery_options
dynamic-checkout_checkout_api_post_delivery_options
```